**Clearing review findings that block Claude Approvals**

Findings posted by Code Review can keep a GitHub pull request from passing Claude Approvals. The standard remedy is to correct them and push the change. Resolving the findings' threads is an option when you are named in the policy's `findings` list, but it may not release the check, and in that case a pushed fix is still needed. The check title for this state is **Held by Code Review's findings**.